# Briefing: What a Finished Competitive Brief Should Look Like

**Subject.** The competitive-brief skill belongs to Anthropic's product-management plugin, which is primarily designed for Cowork, Anthropic's agentic desktop application, and also works in Claude Code. Its argument is a competitor or a feature area:

```
/competitive-brief $ARGUMENTS
```

**Layout.** The skill instructs Claude to use tables for feature comparisons and to give each section a clear header.

**Where the value sits.** The strategic implications section has to be concise and actionable. The skill calls these implications the "so what" and rates them the most valuable part of competitive analysis, with the direct instruction "Do not skip this."

**Treatment of competitors.** Competitor strengths are to be reported honestly. The skill's reason is that dismissing competitors makes the analysis useless.

**Point of view.** The brief concentrates on what matters to customers, not on what matters to product teams. The skill's illustration is that customers do not care about architecture elegance.

**Caution on pricing.** Because pricing is hard to compare fairly, the brief should state its caveats. Three are named: different packaging, usage-based versus seat-based models, and enterprise custom pricing.

**Caution on age.** Competitive analysis has a shelf life, according to the skill. A brief should therefore note its date and flag the areas that change quickly.